**We just settled a dispute, and I typed that the matter "is done." Am I right that this is the kind of moment the matter-close skill in claude-for-legal is built for?**

Yes. The matter-close skill in the litigation-legal plugin of Anthropic's claude-for-legal repository lists exactly that among its triggers: a user saying "[matter] is done". Its description also covers a user who simply wants to close a matter, and anyone who needs to record how one ended, whether by settlement, dismissal, judgment, withdrawal or consolidation. Your settlement fits on both counts, so `/matter-close` with the matter's slug (its identifier in the matter log) is the command to use.